During an incident, updates go to different readers: responders, executives, customers, or an incident commander receiving a handoff. Drafts of all four kinds can be produced in Claude from the incident evidence kept in Rootly, for use as stakeholder briefs or status updates. The Rootly plugin, listed in the Claude marketplace, does this through its skill named incident-communications.